Whether to retry in the same Slack thread or open a new one depends on what changed in Claude Tag. If the bundle itself was added to the channel after the thread began, it may not reach that thread, and a fresh thread is the way to use its entries. If you only saved a new domain entry allowing a hostname, a short wait is enough. New and existing threads both get the entry in about a minute, once Agent Proxy picks it up.